Jun is building a dashboard for a hospital network's engineering leads that shows each team's Claude Code configuration. For the newly formed mobile team, his request comes back with HTTP status 404, and he wants to know what to display.

He called this endpoint of the beta Claude Code Managed Settings API:

```
GET /v1/organizations/claude_code/managed_settings/rbac_groups/{rbac_group_id}
```

The error code is `rbac_group_managed_settings_not_found`, which means that this RBAC Group, the group the mobile developers belong to, has no Claude Code managed settings. Jun's dashboard can show exactly that for the team. The error's `details` object has the type `BetaRBACGroupManagedSettingsNotFoundErrorDetails` and carries the same `error_code`. If the mobile team should have settings of its own, a POST to the same path creates them.